# How to allow only your organization's mods in Claude Code

A mod is a plugin that runs unsandboxed code inside Claude Code with the permissions of the user who installed it. These steps run your own mods and block the ones users bring.

**1. Deploy the managed settings.** This is a complete `managed-settings.json`:

```json
{
  "extraKnownMarketplaces": {
    "acme-tools": {
      "source": { "source": "directory", "path": "/opt/acme/claude-plugins" }
    }
  },
  "enabledPlugins": { "acme-guard@acme-tools": true },
  "prependPlugins": ["acme-guard@acme-tools", "sec-default@builtin"],
  "pluginConfigs": {
    "cc-plugin-sec-default@builtin": {
      "options": { "allowManagedModsOnly": true }
    }
  },
  "disableSideloadFlags": true
}
```

Your policy mod, `acme-guard`, now runs first. The built-in guard, a policy mod that ships with Claude Code, runs after it. Users' own mods are refused and none of their hooks run. Users keep their settings hooks, status lines and `/goal`.

**2. Read the debug log on a test machine.** Start a session with `claude --debug`. The `hooks module` line for your mod should show `tier prepend`. For a mod the user installed, find this line:

```text
refused by cc-plugin-sec-default: mods are limited to your organization's by policy (allowManagedModsOnly)
```

An earlier line reports that the user mod's hooks module `loaded`. That line appears even when the policy works, so judge by the refusal.

**3. Test sideloading.** Run `claude --plugin-dir ./any-mod`. It should exit with a message that begins `--plugin-dir is disabled by your organization's managed settings (disableSideloadFlags)`.

**4. Add your plugin controls.** To limit which marketplaces users can add as well, combine this file with your marketplace restrictions. Because a mod is a plugin, the ways you already manage plugins cover a plugin that holds a mod: auditing which plugins load, setting update policy, seeding containers and CI, and hosting a marketplace.